**Q: I assumed that keeping the newest turns word for word after summarizing would protect their thinking. Wrong?**

On Claude API models with preserved thinking, such as Claude Fable 5.1, that assumption doesn't hold. A thinking block's signature covers every message before it, so replacing older turns with a summary invalidates the thinking in the tail you kept. This shape, keep-tail compaction, has no natural append-only form (one that leaves already-sent content unchanged), and neither does background compaction, unless your product uses the `compact-2026-09-04` beta for on-demand compaction. Check that the beta is available for your model and platform first. Without it, measure what the compaction costs in lost reasoning, set `prefix_mismatch_behavior` explicitly, and log `input_transformations` or the 400s.